**`anthropic-version` and `anthropic-workspace-id` on Delete Skill Version (Claude API)**

`anthropic-version` and `anthropic-workspace-id` are the two headers defined for the Claude API's Delete Skill Version endpoint, `DELETE /v1/skills/{skill_id}/versions/{version}`, which deletes one version of a skill. Each header takes a string value, and each is optional. A curl request can set them like this:

```bash
-H 'anthropic-version: 2026-10-21' \
-H "anthropic-workspace-id: $ANTHROPIC_AWS_WORKSPACE_ID"
```

The second line comes from the request form used on Claude Platform on AWS.